Whether a record should survive decides how to retire a Claude Managed Agents vault or one of the end-user credentials stored in it. If an audit trail is needed, choose archive, since the secrets are purged but the record stays. If nothing should remain, the operation is delete, a hard removal that keeps no record of the vault or credential. Both operations belong to the vaults feature, which is in beta.